Legacy ZDR (Zero Data Retention) organizations finish an Enterprise Frontier Safeguards (beta) setup on Claude Platform on AWS with two steps after the workspace exists. To use their own key, they create and register it, then attach it on the workspace's Data retention page (https://platform.claude.com/data-controls/retention); attachment is permanent. Then they check the setup. During creation, an unselectable card or bucket, or a workspace the Claude Console doesn't finish creating, means contacting the Anthropic account team.